**Preparing EFS key instructions for a customer**

A customer who creates an encryption key for Enterprise Frontier Safeguards (EFS) on Claude Platform needs two IDs that tie the key to their account with the platform, plus a destination for the key details. The platform supplies all three by editing a template. Its organization ID goes in each `<ORGANIZATION_UUID>` placeholder, and the customer's user profile ID goes in each `<USER_PROFILE_ID>` placeholder, including those inside the AWS key policy snippet. The destination has no placeholder and is written in. The template is named `customer-key-setup.md`.